A drone crop-monitoring service has used the Claude API with links to aerial field images. A new contract moves its calls to Amazon Bedrock, and the engineer doing the port assumes the same requests will carry over.

Two things need changing. First, Claude vision on Amazon Bedrock and on Amazon Bedrock (bedrock-runtime) accepts only base64 image sources, in which the encoded image sits inside the request body. URL references and Files API `file_id` references are unavailable there, so the service must fetch each picture and encode it. Second, size is tighter: each image is limited to 5 MB, measured in its base64-encoded form, and the total request size is lower as well. The engineer should check the encoded size rather than the size on disk, shrink any image that exceeds 5 MB, and watch how many images share one request. Vision is stable on both Bedrock platforms.